A recipe planning app has a habit in its Go tool loop: whenever it returns a tool's output, it adds a short text block to the same user message, such as "remember the user is vegetarian". The developer is now letting executed code call the pantry lookup tool and asks whether the habit can stay.

It can't on that turn. With programmatic tool calling on the Claude API, where a tool sets `AllowedCallers` and sits beside `CodeExecutionTool20260120Param`, a pending call arrives as a `ToolUseBlock`. The user message in the request that answers it must hold only `tool_result` blocks, the blocks that carry a tool's output. The reminder text has to be left out of that message.

In the Anthropic Go SDK, the same request also passes the container id as `anthropic.MessageCreateParamsContainerUnion{OfString: anthropic.String(id)}`. Without the id, the API rejects the request.